Getting named counterparties into TRES takes a round trip through a spreadsheet. For every recognized address the user types a Contact Name and may also add a Contact Tag such as `Exchange`, `Vendor` or `Treasury`. The contacts import skill then uploads the completed "Contacts" sheet to TRES. The sheet being edited is the one exported earlier by tres-export-3rd-party-contacts, a skill in the TRES Finance plugin for Claude Code.